Shopify Customer Support by Chatway is a Claude marketplace plugin whose listing says it prioritizes tickets and uncovers recurring complaints. The listing names five channels for this work: website live chat, WhatsApp Business, Instagram DMs, Facebook Messenger and email. The plugin works with Chatway conversations and does not have direct access to a store's live orders.